**A school approved twice, and only one ID was saved**

A parent-newsletter generator has one stored connection for a school district, but its developer suspects the district connected again later. Now the district is leaving, and every tie to the app has to go.

Linked billing, in the Claude Platform OAuth beta, accepts `user_profile_id` instead of `connection_id` at `https://auth.claude.com/v1/oauth/revoke`. That form ends all connections of your app on the user profile, including one the customer created after you stored your IDs.

```python
import os
from pathlib import Path

import httpx2  # comes with the Anthropic SDK

response = httpx2.post(
    "https://auth.claude.com/v1/oauth/revoke",
    json={
        "user_profile_id": "uprof_01HV9Z",
        "client_id": "clid_01ABcDeFgHiJkLmNoPqRsTuV",
        "client_assertion_type": "urn:ietf:params:oauth:client-assertion-type:jwt-bearer",
        "client_assertion": Path(os.environ["CLIENT_ASSERTION_FILE"]).read_text().strip(),
    },
    timeout=10,
)
print(response.json()["revoked_connection_ids"])
```

When the goal is to end one known connection, `connection_id` remains the choice.